**The data-isolation guarantee in eval hill-climbing**

The data-isolation guarantee is the assurance that nothing from the held-out test set leaks into a proposed change while hill-climbing a Claude-powered app. It rests on a separation of roles. The outer session, which runs the loop, does not read transcripts itself and sees only scores when choosing changes. Transcript reading belongs to an analyzer subagent limited to the train split, so the thing proposing changes never sees anything but train data.